An Excel trainer who teaches what-if analysis expects to find the spreadsheet's built-in what-if tool behind the scenario grids in a valuation model, and is surprised to see ordinary formulas there. That is what the dcf-model skill in Anthropic's financial-services GitHub repository asks for when Claude builds a discounted cash flow (DCF) model.

The skill includes a terminology reminder. "Sensitivity tables" means simple 2D grids with row headers, column headers and a formula in each data cell. It does not mean Excel's Data Table feature, the one reached through Data → What-If Analysis → Data Table. Claude is told to use openpyxl, the Python tool the skill uses for generating a standalone .xlsx file, to write regular Excel formulas into each cell. When running inside Excel as an Office add-in, the skill says to use Office JS instead, with the same principles.